A regional sales director has just asked Claude:

```
Set up a scheduled task for every weekday at 8am: pull our open pipeline from the connected CRM, summarize the deals that changed stage yesterday, and post the digest to our team channel.
```

She is tempted to consider the job finished and tell other managers to copy it.

One check comes first. A Claude scheduled task is a saved prompt that runs automatically, with the same access as any other task, so whatever it produces lands in the organization's real tools. She should review the result as she would a new hire's first report. After the first run, she opens the channel and confirms that the digest is there, covers yesterday's changes, and reads the way her team expects. Punctuality alone is not enough: a task that runs on time but posts the wrong summary is one the team will quietly stop trusting.